**Let members add plugin marketplaces (Claude for Government)**

**Let members add plugin marketplaces** is an Integrations setting on the Claude for Government **Config** page that lets members add plugin marketplaces and install plugins from them. It is off by default and applies to Claude Desktop 1.37937.0 or later and to Claude Code. While off, it also narrows **Plugin sources**, the setting for which marketplaces members can install Claude Code plugins from. Marketplaces that members added earlier are hidden while it is off, and this hiding needs Claude Desktop 2.16120.0 or later.